**Worked example: fifteen invitees, one rejected calendar event**

A user asks a Python agent built on the Claude API (model `claude-opus-5-6`) to schedule a one-hour all-hands meeting for fifteen people. The request includes a `tools` array with `create_calendar_event`, whose implementation refuses more than ten attendees.

*Step 1: Claude asks for the tool.* Once Claude determines that a call is needed, the response carries `stop_reason: "tool_use"`. Its content includes a `tool_use` block with three things: the tool's name, a unique `id`, and the structured `input` (here the title, times and attendee list).

*Step 2: the application runs it.* Below, `block` is that `tool_use` block.

```python
def create_event(tool_input):
    if len(tool_input.get("attendees", [])) > 10:
        raise ValueError("Too many attendees (max 10)")
    return {"event_id": "evt_123", "status": "created"}

try:
    reply = {
        "type": "tool_result",
        "tool_use_id": block.id,
        "content": json.dumps(create_event(block.input)),
    }
except Exception as exc:
    reply = {
        "type": "tool_result",
        "tool_use_id": block.id,
        "content": str(exc),
        "is_error": True,
    }
```

*Step 3: the outcome goes back.* Success and failure both travel in a `tool_result` block, and in both branches `tool_use_id` is copied from the `id` of the call being answered. With fifteen attendees the exception fires, so the block holds the text "Too many attendees (max 10)" and `is_error: true`. That flag is the only structural difference from a successful result.

*Step 4: Claude responds to the error.* Because the program reported the failure instead of crashing, Claude can retry with corrected input, ask the user for clarification, or explain the limitation. The expected reply from `claude-opus-5-6` in this scenario explains that the calendar allows only 10 attendees per event and offers to split the meeting into two sessions or let the user pick 10 people.